**Code review: hard-coded token numbers in a Python ticket router**

This pull request moves a support-ticket router from Claude Haiku 4.5 to Claude Haiku 5.5 on the Claude API. It leaves the following Python settings file untouched:

```python
# budgets.py: measured on Claude Haiku 4.5
SYSTEM_PROMPT_TOKENS = 2000
AVG_TICKET_TOKENS = 600
MAX_TOKENS = 300  # sent as max_tokens

def input_tokens_per_day(tickets):
    return tickets * (SYSTEM_PROMPT_TOKENS + AVG_TICKET_TOKENS)
```

**Comment on the first two constants.** Both were measured on the old model. Claude Haiku 5.5 turns identical text into approximately 30 percent more tokens than Claude Haiku 4.5 does, so `input_tokens_per_day` now underestimates, and so does the cost forecast built on it. Please don't fix this by multiplying by 1.3. The size of the increase varies with the content, which means the system prompt and the tickets may not grow by the same proportion. Recount each one for Claude Haiku 5.5.

**Comment on `MAX_TOKENS`.** An existing `max_tokens` value remains valid on Claude Haiku 5.5, but this one needs another look. The same text now uses more tokens. In addition, adaptive thinking, in which the model determines when and how much to think, is on by default in Claude Haiku 5.5, and thinking tokens count toward `max_tokens`. A small limit can stop the response after a `thinking` block, before any text appears.

**Reply to the author's question, "Does the tokenizer force changes to the request builder?"** No. Requests and responses keep their shape regardless of the tokenizer. Its effect is on quantities that are measured or budgeted in tokens, which describes every number in this file. Other Claude Haiku 5.5 changes do affect requests, such as the error on assistant message prefill, and need a separate check.

Changes requested: recount the prompts, reconsider `max_tokens`, and regenerate the cost estimate.